A high school history teacher signed up on her own over the summer, verifying with her district email address. Now the district has announced that it is adopting the same AI product for everyone, and she wonders what happens to her.

Claude for Teachers handles this case through domain capture. Teachers who already verified for Claude for Teachers on a school or district's domain move into that school or district's centrally managed account. The deciding condition is the domain: she verified on the district's domain, and the district's administrator connects that email domain during setup. In the centrally managed account, the school or district administrators manage the accounts, and usage limits match those of individual Claude for Teachers accounts.